Pasting every transcript into a results page gets expensive as an eval hillclimb on a Claude app continues, because the volume is the product of cases, reps (repeated runs per case) and rounds of changes. A page built alongside `report.html` avoids that growth by linking transcripts, tool results and large artifacts instead of inlining them. Score cells follow the same approach and link to a trace file when there is one, so every number leads to its evidence by link.